**Q: I'd love for everyone at our company to have the same skills in Claude Desktop's Code tab without each person copying files around. What's the right way to do that?**

Deploy them as enterprise skills. An enterprise skill is installed once on a machine and serves all of that machine's users, and this approach covers both local and SSH sessions.

Install the skills on the machine where the session runs:

- **Local sessions**: each user's computer.
- **SSH sessions**: each remote host.

A team that works over SSH therefore needs the skills on the remote hosts, while local work needs them on the laptops. Use the path for that machine's platform, such as `/etc/claude-code/.claude/skills/<skill-name>/SKILL.md` on a Linux host.